**Q: I get that some tasks *can* be split across simultaneous Claude calls, but when is it really worth the effort?**

Two conditions make a parallelization workflow especially useful. The first is that each sub-task benefits from specialized prompting, as when every material in a recommendation app needs its own criteria for things like strength requirements or temperature resistance. The second is that you want thorough coverage of different possibilities without overwhelming Claude with too much complexity at once. The pattern gives each possibility a dedicated request, runs those requests in parallel, and finishes with an aggregator request in which Claude compares the analyses and makes a final recommendation.